# Publishing a manuscript compared with sharing participant data

Section 10.11 of a protocol drafted with the clinical-trial-protocol skill, from Anthropic's life-sciences repository, covers both the publication of manuscripts and the sharing of individual participant data (IPD). The two routes differ in who takes part, in timing and in the sponsor's role.

| | Manuscripts | IPD sharing |
|---|---|---|
| Who | Authors meeting the International Committee of Medical Journal Editors (ICMJE) criteria | Qualified researchers |
| What | A primary manuscript, plus secondary manuscripts for exploratory and subgroup analyses | Deidentified data at participant level |
| When | Primary manuscript targeted within 12 months of study completion | After the primary manuscript is published, typically 6-12 months later |
| Sponsor's role | Reviews for accuracy and to protect confidential information | Receives the request |
| Conditions | Sponsor may request delays for patent filing or confidentiality | Data use agreement required |

Authorship rests on four ICMJE criteria. An author makes substantial contributions to conception/design or to data acquisition, analysis or interpretation, and drafts the manuscript or revises it critically for intellectual content. An author also gives final approval of the version to be published and agrees to be accountable for all aspects. Representatives of the sponsor may appear as co-authors if they meet these criteria. When authorship is disputed, the steering committee or the principal investigator (PI) settles it.

The length of sponsor review is left as a placeholder of [X] days, with 30-60 days offered as an example.

Data access is conditional: the skill says that deidentified IPD "may be available upon reasonable request after publication". The stated purposes are meta-analyses and secondary analyses, and the requester must specify a research question.